`password` is the parameter of `client.join()` that carries the meeting password in Zoom Meeting SDK Web Component View, Zoom's embeddable meeting UI for web applications. The name is written entirely in lowercase. The Component View skill of the partner-built Zoom plugin in Anthropic's knowledge-work-plugins repository flags this spelling with a comment in its sample code:

```javascript
await client.join({
  signature: signature,
  sdkKey: sdkKey,
  meetingNumber: meetingNumber,
  userName: userName,
  password: password,  // lowercase!
  userEmail: userEmail,
});
```